`permission_policy` is the field that sets the permission policy of a tool on a Claude Managed Agents (beta) agent. It is spelled `permissionPolicy` in Java and PHP, and `PermissionPolicy` in C# and Go. Custom tools, the tools your own code runs, default to `always_allow`. The MCP toolset has a different default, `always_ask`. A Model Context Protocol (MCP) tool wrapped as a custom tool takes the custom tool default, so add the field to each wrapped tool.